Every autumn, Hannah rebuilds the same customer summit by hand, and she would much prefer to start from last year's setup. Her worry is making a copy she cannot look over beforehand.

Blackthorn Forge MCP, the MCP server that lets Claude operate Blackthorn Events in Salesforce, includes a clone function in its events, sessions and tickets tools. According to Blackthorn, it can clone an event in seconds, with a dry-run preview first. A dry run shows the planned result before the real operation happens, so Hannah has something to review ahead of the copy.

Blackthorn's own sample wording is "Clone last year's user conference into a new event for October." The same group of tools also creates and updates events, ticket types and sessions, so Hannah can then ask Claude to change a session or add a ticket type.